A developer starting a tool that generates sign-up pages for amateur sports leagues remembers that earlier Claude models needed long coaching to avoid bland, interchangeable layouts. She plans to paste in the same lengthy text again and wonders whether Claude Opus 4.8 still calls for it.

Less is needed now. For earlier models, Anthropic recommended a lengthier prompt snippet, found in the frontend-design skill, to steer clear of the generic patterns that users call the "AI slop" aesthetic. Claude Opus 4.8 requires less frontend design prompting than those models and generates distinctive, creative front ends from more minimal guidance, so a short note on fonts, colors and layouts to avoid is a reasonable starting point.

Variety is a separate matter. Claude Opus 4.8 has a persistent house style of cream backgrounds and serif type, so she should still give a concrete spec or have the model propose options before building.